**Worked example: triaging a startup's NDA with the nda-review skill**

Suppose a salesperson receives a non-disclosure agreement (NDA) on a startup's own form and runs it through the commercial-legal plugin from Anthropic's claude-for-legal repository. The plugin's nda-review skill sorts NDAs against the team playbook in `~/.claude/plugins/config/claude-for-legal/commercial-legal/CLAUDE.md`. This hypothetical NDA has two notable features.

*An employee non-solicit.* This falls under the restrictive-covenant check, which also looks for customer non-solicits, non-competes, exclusivity, and any limit on who else the receiving party can engage with. Assume the playbook says nothing here. The skill then tells Claude to ask, because such covenants are jurisdiction-sensitive and the team's posture matters.

*A destruction/return clause with no backup exception.* Claude is directed to check whether the clause excepts standard backup and archival retention systems. Some teams require that carveout and will push to add it, and others accept an NDA that lacks it. The team's recorded position governs, and Claude is told to ask if none exists.

The counterparty's size matters next. According to the skill, startups will usually accept the company's own form, so for a startup NDA with issues the fastest path is often "let's use ours" rather than redlining theirs. The skill neither negotiates nor drafts, so the salesperson would pull the company's form from the CLM (contract lifecycle management system) or document system.

Finally, the skill has Claude read `closing_action` under `## NDA triage preferences`. Suppose it holds this value:

```
closing_action: "Forward this output and the NDA to your contracts
manager."
```

That text is appended verbatim. Had the setting been left unconfigured, the appended line would be "Route final NDA through your standard approval process."